A team running a museum catalog keeps a hand-tuned description of each artifact record's JSON shape. Their TypeScript service asks Claude to fill in records, and they want the API to receive precisely what they wrote, with no adjustments along the way.

The Claude TypeScript SDK sends plain JSON schemas for structured outputs, the feature that makes a response follow a schema, through `jsonSchemaOutputFormat()`. By default this helper transforms the schema in the same way as `zodOutputFormat()`, its Zod-based counterpart. To send the schema unchanged, pass `{ transform: false }` as the second argument:

```typescript
import { jsonSchemaOutputFormat } from "@anthropic-ai/sdk/helpers/json-schema";

const format = jsonSchemaOutputFormat(
  {
    type: "object",
    properties: { artifact_name: { type: "string" } },
    required: ["artifact_name"],
    additionalProperties: false
  } as const,
  { transform: false }
);
```

The result goes in `output_config.format` on `client.messages.parse()`. The team should set `additionalProperties` to `false` on every object and remove unsupported schema features, which return a 400 error.